# Briefing: the NVIDIA FLARE plugin for Claude

**What it is.** The Claude marketplace on claude.com lists a plugin called NVIDIA FLARE. It supplies skills for working with NVIDIA FLARE, shortened to NVFLARE in the skill names and descriptions. The listing summarizes its coverage as federated learning conversion, job diagnosis, federated statistics, and Auto-FL optimization and reporting.

**What it includes.** Six skills are named under "What's included":

- `nvflare-autofl`
- `nvflare-autofl-report`
- `nvflare-convert-huggingface`
- `nvflare-convert-lightning`
- `nvflare-convert-pytorch`
- `nvflare-diagnose-job`

Every name starts with `nvflare-`, and the rest indicates the task. Three are conversion skills, two concern Auto-FL, and one covers diagnosis.

**Two skills that look back at a run.** Both `nvflare-diagnose-job` and `nvflare-autofl-report` deal with something that has already happened, but they answer different questions.

The diagnosis skill applies when a user asks why a reported NVFLARE job failure signal occurred. Its description counts six signals: the job failed, it stalled, it timed out, it lost clients, it ended with `EXECUTION_EXCEPTION`, or it produced suspicious errors.

The reporting skill applies to an NVFLARE Auto-FL campaign that was stopped or interrupted. According to the listing, it generates four outputs: a reproducible final report, a literature-outcome synthesis, a JSON summary, and a refreshed progress plot.

A request to explain a timeout therefore matches `nvflare-diagnose-job`, while a request to write up a halted Auto-FL campaign matches `nvflare-autofl-report`.